# How to set up the SSH server for Claude Desktop remote sessions

Claude Desktop's SSH remote sessions run the Claude Code engine on a host that users reach over SSH. These steps prepare that host's SSH server.

1. **Turn on the SFTP subsystem.** Linux and macOS hosts where this isn't possible have a separate set of requirements for running without SFTP.

2. **Allow several sessions per connection.** This applies when devices use Claude Desktop's built-in SSH client. If `sshd_config` contains `MaxSessions 1`, raise the number, for example to 10, which is OpenSSH's default. The alternative is to have devices use the OpenSSH client.

3. **Test the key exchange.** The host must offer `ecdh-sha2-nistp521`, and so must any jump host. From a terminal on a device, run the following with the name of the host or jump host:

   ```
   ssh -S none -o KexAlgorithms=ecdh-sha2-nistp521 <host>
   ```

   Add `-p <port>` when the port isn't 22.

4. **Fix the key exchange if the test fails.** The message `no matching key exchange method found` means that `ecdh-sha2-nistp521` has to be added to the server's `KexAlgorithms` setting. Reload the SSH server afterward. Most servers that offer only `diffie-hellman-*` key exchanges are refused by Claude Desktop.

5. **Leave forwarding as it is on the session's host.** That server doesn't need to allow TCP, Unix socket, agent, or X11 forwarding. A `ProxyJump` host is different: it must allow TCP forwarding to the SSH port of the session's host.